Omar's infrastructure team has had a weekly digest for a month, and it covers their main channel well. Lately, though, much of the discussion happens in a separate incidents channel, and Omar has been pasting a list of merged code changes under the digest by hand.

The digest comes from a Claude Tag routine, a scheduled task that builds a post from the channel's threads and the tickets and pull requests linked in them. More sources can be added later with another message, such as another channel or the week's merged pull requests. Omar sends, "@Claude, have the weekly digest also read the incidents channel and include the week's merged pull requests." Anyone in the channel can make such a change, and Claude applies it from the next run.